**Peek panel reply input**

The reply input in the peek panel of Claude Code's agent view (`claude agents`, research preview) sends a message to the selected background session: open the panel with `Space`, type, and press `Enter`. Starting the reply with `!` sends a Bash command instead. When voice dictation is enabled in hold mode, holding your push-to-talk key while the reply input is focused dictates the reply. Dictation works the same way in the dispatch input, the field at the bottom of agent view for new tasks.